**Zoom Whiteboard API: base URL and size**

The Zoom Whiteboard API, as inventoried in the Whiteboard reference of the Zoom plugin for Claude, is served from the base URL `https://api.zoom.us/v2`. The reference counts 32 endpoint operations spread over 21 path templates and grouped under 8 tags, which are the categories that organize the endpoints. By tag, the operation counts are Archiving 3, Collaborator 4, Document 5, Export 3, File 2, Import 2, Project 12 and Settings 1.